No sandbox pod in the output of `kubectl -n cma get pods`, only the dispatcher's? On a Kubernetes install of self-hosted Claude Managed Agents, a session's pod goes away by default roughly 5 minutes after the agent's turn is over. Ask for another `hostname` run, then look for a pod whose name matches the reply. Ctrl+C exits the chat when you're done. Such a test session starts in the environment that the charts create, so where the quickstart says `compose-sandbox`, you enter `default`.